**Which chunks should I include when I can't send the whole document?**

*I've built RAG pipelines before. For contextual retrieval on a long document, which neighbors does Claude need to see to situate a chunk?*

Include two groups alongside the target chunk. The first is a few chunks from the start of the document, since openings often hold a summary or abstract. The second is the chunks immediately preceding the target, which supply local context.

Take a document split into nine chunks, where you want context for chunk 9. You would give Claude chunks 1, 2 and 3 from the beginning, plus chunks 7 and 8 from just before the target. Chunks 4 to 6 stay out of the prompt. Claude uses those five chunks to write the snippet that situates chunk 9.